**Reading what Claude asked and what the user answered (TypeScript Agent SDK)**

An app that wants both sides of a structured question, the prompts shown and the replies given, finds them in one object. The `questions` array holds each `question` with its `header`, its `multiSelect` boolean and its `options`, where an option has a `label`, a `description` and an optional `preview`. Replies sit in `answers`, typed `Record<string, string>`. The fields `response`, `annotations` and `afkTimeoutMs` may be absent. This object is the `AskUserQuestion` tool's output, typed as `AskUserQuestionOutput`.

```typescript
import type { AskUserQuestionOutput } from "@anthropic-ai/claude-agent-sdk/sdk-tools";

function logExchange(out: AskUserQuestionOutput) {
  for (const q of out.questions) console.log(q.header, q.question, q.multiSelect);
  console.log(out.answers);
}
```